An identity assertion, in Enterprise Managed Auth for Claude connectors (Team and Enterprise plans), is a signed JSON Web Token (JWT) that Claude presents to the connector's authorization server. The authorization server validates the assertion and returns an access token. From the MCP server's side nothing new arrives: it receives the same kind of bearer token that it would get after the interactive OAuth flow.